**I already have my tool's arguments as one JSON object. Can the MCP Inspector CLI take that directly, and will every string in it stay a string?**

Yes to the first part: `--tool-args-json` accepts the entire argument object and bypasses `key=value` parsing.

```bash
mcp-inspector --cli <server> --method tools/call --tool-name mytool \
  --tool-args-json '{"zip":"10001"}'
```

That command (with `<server>` replaced by your target) sends `"10001"` as a string, not a number.

The second part has a condition. String values still go through conversion based on the tool's input schema, so a string is preserved only if the schema types that property as a string or leaves it undeclared. Also note that `--tool-args-json` and `--tool-arg` are mutually exclusive, so pick one per run.